Claude for M365 scopes its on-device data in two ways. Conversations, memory notes, and the Outlook writing style guide belong to the individual user. Uploaded skills, connector registrations, crash-detection records, and conversation parts that earlier versions moved out of Claude's working context belong to the storage location, so anyone who reaches the same store shares them. A connector registration holding organization and account IDs is the exception. The sharing applies only where people use one operating system account, so give each person their own.